# Design note: two MCP Apps for a platform team

**Context.** Our Model Context Protocol (MCP) server handles deployments and issue triage through text. Both tasks are awkward as pure conversation, so we plan two MCP Apps, which are interactive HTML interfaces that the server returns and the host renders in the chat.

**App 1: deployment form.** A deployment involves dozens of choices that depend on each other. Today the user answers them in turn: region first, then instance size, then whether to enable autoscaling. The MCP App will show every option at once on a form that has validation and defaults.

**App 2: triage queue.** Triage means examining items one by one, the same multi-step pattern found in approving expense reports or reviewing code changes. The MCP App will offer navigation controls, action buttons and state that persists from one interaction to the next.

**Framework.** MCP Apps are made of standard web primitives and accept any framework or none. The modelcontextprotocol/ext-apps repository offers these starter templates:

- `basic-server-react`
- `basic-server-vue`
- `basic-server-svelte`
- `basic-server-preact`
- `basic-server-solid`
- `basic-server-vanillajs`

They illustrate recommended patterns for each framework and are not requirements. The team already writes Svelte, so we start from `basic-server-svelte`.

**Talking to the host.** We can use the `App` class from `@modelcontextprotocol/ext-apps`, or we can implement the MCP Apps postMessage protocol ourselves. The class is an optional convenience wrapper, and the direct route suits teams that want to avoid dependencies or need tighter control. Neither concern applies to us, so we choose the `App` class.